`bypassPermissions`, the Claude Agent SDK permission mode that runs tools without permission prompts, carries extra risk when subagents are involved, because they inherit it from the main session. A subagent can have a different system prompt and less constrained behavior than the main agent, so inheriting this mode gives it full, autonomous system access. The actions that no mode auto-approves are still excepted for subagents.